**Timestamps and editability of a new Claude Tag network rule**

The value `2026-12-01T17:00:00Z` appears twice in the sample response for a rule just added to a Claude Tag Bundle with Create Bundle Domain (Claude API, beta). It is both the creation time, `created_at`, and the time of the last change, `updated_at`, each in date-time format. The same response carries a boolean set to `false`. That flag would be true if the API could neither update nor delete the Bundle Domain, and its name is `read_only`.